**Why swapping two agents reruns three**

Take a Claude Code workflow script that launched agents A, B, C, and D, and change it so the order becomes A, C, B, D. On relaunch only A comes back from cache; C, B, and D all execute again. The second agent to start is now C where it used to be B, so its prompt no longer matches, and everything from that point on reruns even if it had finished. A changed result from an earlier agent can trigger the same cascade. This is dynamic workflow replay, which matches saved results by start order.